`editZoomRoomTag` and `deleteZoomRoomTag` are the Zoom Rooms API operations that act on one tag, identified by `{tagId}` in the path. The edit operation uses `PATCH`, and the delete operation uses `DELETE`.

```
PATCH  https://api.zoom.us/v2/rooms/tags/{tagId}
DELETE https://api.zoom.us/v2/rooms/tags/{tagId}
```

They are two of the seven operations in the Zoom Rooms Tags group of the Zoom plugin's `rooms.md` reference, in the anthropics/knowledge-work-plugins repository.